The `max_tokens` field of a `BetaFallbackParam` entry in the Claude API's beta Messages API is optional and takes a number or null. A number replaces the request's `max_tokens` for the fallback attempt that uses the entry's `model`. Leaving the field out or setting it to `null` makes the attempt use the request's `max_tokens`. These two entries, with a placeholder model, both inherit the request's value:

```json
{"model": "<substitute model>"}
```

```json
{"model": "<substitute model>", "max_tokens": null}
```